**"This call was not run" after a Claude Code restart**

In Claude Code, a result beginning "This call was not run. Claude Code could not confirm that the shell is back in the directory where it was approved" means that a shell command you approved did not execute after a restart. The message lists possible causes: the directory may be gone or replaced, lie outside the directory where the session started, or be one that Claude Code needs approval to enter or is not allowed to examine. An alternative third sentence reads `It does not keep track of that directory across a restart in a session that has been in a worktree.`